Whether a model ever sees an error from a Model Context Protocol (MCP) tool depends on how the server reports it. One kind of error is forwarded back to the model; the other stops at the MCP client, which handles it at the application level, so its message stays invisible to the model. SEP-1303, the Final MCP proposal from 2025-08-05, calls the forwarded kind Tool Execution Errors and the intercepted kind Protocol Errors.